**Planning a second-choice model for long manuals**

An appliance maker generates repair manuals with Claude and wants two things: long manuals that continue after a pause, and a second model to step in when the first can't serve the request. The developer plans to use the Claude SDK's fallback middleware for the second goal.

That combination fails. For a request that enables Resumable Messages (beta, header `resumption-2026-10-08`), the fallback middleware returns an error, and it doesn't work with the SDK's automatic resuming either. The replacement is server-side fallback, where it is available.

One limit shapes the design. When the SDK resumes automatically, a single turn can span several requests, and only the first of them can fall back on the server. The resuming requests that complete a manual don't get server-side fallback.